Asking plain-language questions of billing, revenue and contract data, without writing custom integration code, is what Tabs says its users can do once their AI tools are linked to Tabs. That link is the Tabs MCP connector, offered in the claude.com marketplace and working over the Model Context Protocol.